**Async tool results after a failure or a replay**

Messages handed to the SDK thread helper are not kept if the call fails before any response begins, as can happen with an API error, so the application has to pass them in a second time. This matters for async tools on message threads, a beta feature of the Claude API. A replay, the helper's resend of the full conversation in a new create request, leaves two kinds of block unmodified. One is the later block for a call that was reported as running, and the other is the `tool_result` block marked `status: "running"`.